**What "Server busy reading large transcripts" is not**

"Server busy reading large transcripts" is a Claude Compliance API response with status 429 that is neither a rate limit nor a limit on your organization. It comes from no request budget. Only the local session messages endpoint returns it, and it might do so on a very large session. Local sessions are the ones that run on users' machines, and the endpoint in question is:

```http
GET /v1/compliance/apps/sessions/local/{session_id}/messages
```